Ask two people one question before opening hosts on a self-hosted Claude Managed Agents server: does any port that grants need have a service that trusts requests from your network? The owners of the MCP server and the authorization server must each confirm there's none. If either can't, halt, since the standard setup for workload authorization grants (beta, OAuth tokens per agent) doesn't handle it; your release archive's documentation has other ways to protect that service. Such ports must never be allowed, because saving an agent or starting a session lets someone send MCP requests to every path on allowed hosts and ports, whatever the `urls` setting says.